Devi coaches a youth rowing crew. She uploaded a spreadsheet of practice times to a conversation in her personal Claude project, worked out a training plan, and wants to send the conversation to her assistant coach. Will he be able to open it, reply in it, and look at the spreadsheet?

The Claude changelog of November 13, 2026 sets three limits on threads shared by link, a beta feature on Pro and Max plans. First, anyone who opens the link must be signed in, so her assistant has to sign in before he sees anything. Second, viewers can only read the thread, which means he cannot add messages to it. Third, viewers can't see attachments, so the spreadsheet will not be visible to him through the link. If he needs those practice times, Devi has to get the file to him separately.